A laser-cutting shop wants Claude to draft customer quotes. Its job-management software is extended through a small embedded language that can send web requests but has no Anthropic package to install. The developer wonders whether that rules Claude out.

It does not. Raw HTTP, shown here with cURL, is the way to call the Claude API in two situations. One is a project whose language has no official SDK, which describes this shop. The other is a developer who specifically needs raw HTTP requests. The cURL command below holds the URL, headers and JSON body that the embedded language has to reproduce:

```bash
curl https://api.anthropic.com/v1/messages \
  -H "Content-Type: application/json" \
  -H "x-api-key: $ANTHROPIC_API_KEY" \
  -H "anthropic-version: 2026-10-21" \
  -d '{
    "model": "claude-opus-5-6",
    "max_tokens": 16000,
    "messages": [
      {"role": "user", "content": "Draft a quote for 40 engraved plywood coasters."}
    ]
  }'
```